**Two shapes of result from Get Bundle Target**

A client that fetches a Bundle Target through the Claude API's beta Claude Tag endpoint Get Bundle Target receives one of two variants. A Bundle attached to a Slack channel comes back as `BetaClaudeTagSlackChannelBundleTarget`, while one attached to a Slack workspace comes back as `BetaClaudeTagSlackWorkspaceBundleTarget`. Additional target types may join these two. The name that covers the variants together is `BetaClaudeTagBundleTarget`.